**Fields of `SDKMcpResourceLink`**

`SDKMcpResourceLink`, available from TypeScript Agent SDK v0.3.257, describes a file an MCP tool returned by reference. `uri` (as the server returned it) and `name` (the name the server gave) are required strings. `title`, `description`, `mimeType`, `size` in bytes, and `annotations`, the block's MCP annotations object, appear when the server set them. Claude Code drops a `resource_link` block whose `uri` or `name` isn't a string, and it omits any optional field whose value has the wrong type.

```typescript
type SDKMcpResourceLink = {
  uri: string;
  name: string;
  title?: string;
  description?: string;
  mimeType?: string;
  size?: number;
  annotations?: Record<string, unknown>;
};
```